# Questions and answers: HTTP-level control in the Anthropic Go SDK

**How do I attach a custom header to all Claude API requests from Go?**
Set it once when you create the client with the Anthropic Go SDK:

```go
client := anthropic.NewClient(
	option.WithHeader("X-Some-Header", "custom_header_info"),
)
```

Every request made by this client then carries `X-Some-Header`.

**One call needs a different value for that header. Do I need a second client?**
No. Pass the option again on that call with the same header name, and the per-request value wins over the client-level one:

```go
message, err := client.Messages.New(context.TODO(), anthropic.MessageNewParams{
	MaxTokens: 1024,
	Messages: []anthropic.MessageParam{
		anthropic.NewUserMessage(anthropic.NewTextBlock("What is a quaternion?")),
	},
	Model: anthropic.ModelClaudeOpus5_6,
}, option.WithHeader("X-Some-Header", "some_other_custom_header_info"))
```

**Can I use my own HTTP client?**
Yes. `option.WithHTTPClient` replaces the default `http.Client`:

```go
client := anthropic.NewClient(option.WithHTTPClient(&http.Client{}))
```

**What if I want request middleware and not a different HTTP client?**
That is the job of `option.WithMiddleware`. The two options are separate: one adds middleware to requests, and the other changes the `http.Client` that sends them.

**Must I write middleware to get traces of my requests?**
Not for OpenTelemetry spans. The SDK produces a span for every request that it sends, on the condition that your application has registered an OpenTelemetry tracer provider. You can then route the spans to your observability platform.